Context editing (beta) supports twenty model IDs. Fable: `claude-fable-5-2`, `claude-fable-5-1`, `claude-fable-5`. Mythos: `claude-mythos-5-2`, `claude-mythos-5-1`, `claude-mythos-5`, `claude-mythos-preview`. Opus: `claude-opus-5-6`, `claude-opus-5-5`, `claude-opus-5`, `claude-opus-4-8`, `claude-opus-4-7`, `claude-opus-4-6`, `claude-opus-4-5-20251101`. Sonnet: `claude-sonnet-5-6`, `claude-sonnet-5-5`, `claude-sonnet-5`, `claude-sonnet-4-6`. Haiku: `claude-haiku-5-5`, `claude-haiku-4-5-20251001`. The feature selectively clears tool results and thinking blocks from a growing Claude conversation and is enabled with the `context-management-2025-06-27` beta header.